**Troubleshooting: a Claude Code PostToolUseFailure hook did not run**

**Symptom.** A tool call in Claude Code did not succeed, yet the hook registered for `PostToolUseFailure` logged nothing. This event covers only tools that started executing and then failed, so check these causes in turn.

**The matcher names a different tool.** The event is filtered by tool name, with the same matcher values that `PreToolUse` takes. Confirm that the matcher covers the tool that failed.

**The call was invalid.** An unknown tool name is rejected before execution, and so is input that fails schema or tool-specific validation. Validation rejections come back as `tool_use_error` results before hooks run. A `PreToolUse` hook will not have seen them either.

**Permission was denied.** A denial fires `PreToolUse` but not `PostToolUseFailure`, because the tool never started. When the auto mode classifier denies a call, the separate `PermissionDenied` event runs. That event does not run when you deny a permission dialog, when a `PreToolUse` hook blocks the call, or when a `deny` rule matches.

**You cancelled the tool.** Cancelling a running tool does not fire `PostToolUseFailure`. Look at the tool result, which carries the interruption message. The `is_interrupt` input field is easy to misread here. It is an optional boolean on payloads that do arrive, and it is true when the failure reached Claude Code as an abort instead of as an error reported by the tool. Its existence does not mean that a cancellation triggers the hook.